## `~/.claude` and the stored copy of console settings

`~/.claude` is the default location of Claude Code's configuration directory on a developer's computer. Among other files, Claude Code keeps a stored copy of the organization's Enterprise Admin Console settings there. The copy is partial: it doesn't hold the organization's connection, meaning the settings for reaching its provider or gateway, and it doesn't hold the address and headers of the organization's OpenTelemetry collector.